**Are BlueFlame AI's customers mostly giant institutions with thousands of staff?**

No. BlueFlame AI, which builds on Claude, serves alternative investment managers that run lean teams while still needing sophisticated financial analysis at institutional scale. Henry Lindemann, BlueFlame's COO and co-founder, said in Anthropic's case study of the company that it serves lean organizations, which he called "businesses with institutional expectations." He added, "Some may have 50 people managing a very significant pool of capital." The mismatch between small headcount and large analytical demands is the challenge BlueFlame addresses.